**Reviewing `config/tunnel-client.yaml`: which values break things?**

*A colleague hand-edited this file on our Docker Compose install of a Claude Enterprise MCP tunnel. What should I verify?*

Two entries come up in troubleshooting.

The first is `servers`. The subdomain in your connector's URL has to be listed there, in addition to matching a route. Check it when adding the connector fails or no tools appear.

The second is `proxy.url`, whose value must be `http://mcp-proxy:8080`. Check it when the tunnel client's `doctor` diagnostic fails its `local proxy` check, and also look up the error from the proxy's logs among the proxy errors.

The file path is relative to the install's deployment directory.